**Q: We're about to try Claude Approvals. Should we make it a required gate on our main branch right away?**

For most customers, Anthropic recommends against starting there. Claude Approvals is the Claude Ship agent that applies a team's written approval policy to pull requests, and the suggested order has two steps. First, enable it in observe-only mode and use that period to build confidence in it. After that, configure branch protection so that it requires Claude Approvals' green light. Anthropic frames this as teams setting their own pace: they can keep their approval policy running in observe mode until they trust it, and only then make it a requirement.